**A cautious run-out estimate, and when none is given**

Warning an owner too soon costs little, whereas warning too late costs a sale. A run-out date built on that logic takes units on hand and divides by whichever daily selling rate is faster, the past 7 days or the past 28. Some products get no date at all because their rate can't be trusted: a new item with only two weeks of data, or one whose sales were interrupted, is listed individually under "not enough history." This method is set out in inventory-planner, a skill within Anthropic's Small Business plugin.